Data analysis and report generation was called one of the most impactful AI agent tasks by 60% of survey respondents, and internal process automation by 48%. Enterprises cited both more often than the overall sample did, at 65% and 52% respectively. Coding aside, these were the two highest-impact use cases identified in the 2026 State of AI Agents Report, published on claude.com.